A billing report may show a retry of a refused Claude request where the credit token was redeemed but no tokens were moved from `cache_creation_input_tokens` to `cache_read_input_tokens`. That outcome is possible: the amount can be zero, for example when the prompt was already present in the cache of the model that served the retry. It is part of how fallback credit works, the Claude Platform beta (header `fallback-credit-2026-07-01`) for retrying refusals on a different model.